Evaluating an AI tool's analysis is easier when you have written down your expectations first. A few minutes before opening the tool is enough to record your goal, 2–3 patterns or observations you have already noticed in the data, and the form of output that would help: a list of anomalies, particular trends, or a summary. Claude Academy's AI Fluency for Small Businesses course calls these notes your brief and ties their clarity to how easily you can judge what comes back.